**`409` and `413` in the Plugins API**

`409` from the Claude Enterprise Plugins API has three causes: a name is taken, a version's `content_scan` reads `processing`, or a conflicting upload is in progress. `413` means that the request body is over the size limit. That limit is 200 MB for an upload and 32 MB for marketplace validation, which checks marketplace content before you connect it.